**Background sessions in Claude Code agent view**

A background session is a full Claude Code conversation that keeps running without a terminal attached to it. You can open one, reply, and leave whenever you want. These sessions are listed in agent view, the research preview screen opened with `claude agents`. Closing agent view doesn't stop them: they continue while you're away and reappear the next time you open the screen.